Color and labels distinguish the parts of a streamed run in Anthropic's computer-use-best-practices demo. Thinking text appears dim, tool calls are cyan, tool results are yellow, and there is a line marked `[usage]`. The run also prints a `trajectory: runs/...` path, which Claude is told to show a new user at the end when following the demo's `first-run` skill. All of this is what `python -m computer_use` produces in the claude-quickstarts repository's demo.